While adding rubric-checked translation glossaries to a localization product, a developer searches for the extra beta flag that she assumes must be switched on. She has started writing a wrapper that attaches custom headers to every request.

The wrapper is unnecessary. In Claude Managed Agents (beta), the feature she wants is an outcome: a task and rubric that the harness iterates on and grades. Outcomes need no additional header. The SDK sets `managed-agents-2026-04-01` automatically on all `client.beta.sessions.*` calls, which covers both creating the session and sending events to it. This Python SDK call passes no header argument:

```python
client.beta.sessions.events.send(
    session_id=session.id,
    events=[
        {
            "type": "user.define_outcome",
            "description": "Build a French glossary for the app strings in .csv",
            "rubric": {"type": "text", "content": RUBRIC_MD},
        }
    ],
)
```

`RUBRIC_MD` holds her criteria as Markdown.